**Q: My site lists other retailers' offers and sends shoppers to them to buy. I assume that means my scaffolded agent has no checkout tool?**

Correct. The `/scaffold-commerce-agent` interview in the commerce-builder plugin calls this posture a referral surface: it lists other sellers' offers, hands the customer off to buy, and owns no cart, payment, or order lifecycle. Those systems are marked absent, which removes `checkout` along with the cart. The handoff to the seller is your deployment's own presentation extension.

The interview distinguishes two other postures. A single store is the default, and a marketplace is one where third parties author the listings.